A trivia-night company generates question sets with several cooperating agents. Months after launch, the developer finds that transcripts from his earliest experiments still exist. He had assumed that they vanished once the questions were delivered.

Sessions that use multiagent orchestration in Claude Managed Agents (beta) are stateful resources, and their transcripts persist until you delete them. Finishing the task doesn't remove a transcript. To clear out the old experiments, he has to delete them, and a cleanup step in the app keeps new ones from piling up. The persistence is also useful: a transcript he hasn't deleted is still there when he wants to see how a question set came about.

On data retention, multiagent orchestration is not eligible for ZDR (zero data retention). There is a single exception, which is self-hosted Managed Agents under Legacy ZDR.